**Lint rules for Claude Managed Agents tool definitions**

A team that stores agent definitions as JSON can catch these errors before sending a request.

**Rule 1: custom tool shape.** A custom tool, which your application executes, goes in `tools` with `permission_policy` at the same level as `input_schema`. Flag any definition that nests the policy inside the schema. A passing entry:

```json
{
  "type": "custom",
  "name": "get_weather",
  "description": "Fetch current weather for a city.",
  "input_schema": {
    "type": "object",
    "properties": { "city": { "type": "string", "description": "City name" } },
    "required": ["city"]
  },
  "permission_policy": { "type": "auto" }
}
```

**Rule 2: forbidden names.** Fail any custom tool called `mcp__lookup`, `ant__lookup` or `grep`. The API answers 400 when a name starts with `mcp__` or `ant__`, or duplicates a built-in agent tool's name.

**Rule 3: stored `ant__` tools.** Check existing agents as well as new files. When an agent already stores a custom tool with the `ant__` prefix, a new session that would run with it gets a 400, and every update is rejected except one that sends `tools` without that tool.

**Rule 4: complete server entries.** Each MCP (Model Context Protocol) server in `mcp_servers` needs all of `type` (`"url"`), `name` and `url`. The `url` is the server's Streamable HTTP endpoint, and `name` has to be unique.

**Rule 5: matching references.** Each `mcp_toolset` points to a server through `mcp_server_name`. Confirm that the value equals a declared `name`, as it does in this pair:

```json
{ "type": "url", "name": "linear", "url": "https://mcp.linear.app/mcp" }
{ "type": "mcp_toolset", "mcp_server_name": "linear" }
```